**I mentioned something to Claude this morning and I'm about to start a new chat. I figured I'd have to wait until tomorrow for its memory to catch up, since it only writes a summary once a day. Is that still how it works?**

No, that describes the older design. Anthropic replaced the once-a-day summary with a set of separate memory entries, and Claude reads and updates those entries while you are talking with it. Because the updates happen during the conversation itself, what you say can carry into your next conversation right away. You don't need to wait a day for a summary to be written.